**v1 import paths and their SDK v2 equivalents**

`@modelcontextprotocol/sdk/server/mcp.js` and `@modelcontextprotocol/sdk/server/stdio.js` are import paths from v1 of the Model Context Protocol (MCP) TypeScript SDK. In v2 the first becomes `@modelcontextprotocol/server` and the second becomes `@modelcontextprotocol/server/stdio`. The SDK v2 guide in Anthropic's mcp-builder skill warns that most published examples and training data show v1 code, and it says to translate that code before using it. The v2 imports look like this:

```typescript
import { McpServer } from "@modelcontextprotocol/server";
import { serveStdio } from "@modelcontextprotocol/server/stdio";
```